A contract drafting assistant's winning Claude API setup has been through the eval twice, and the team lead asks whether the speedup can be called settled.

Not yet. A measured latency search, which compares many changes on an eval, asks for three full passes for each chosen result and for the baseline, the current setup. A full pass covers the whole eval, less any tasks set aside. The final re-run is one of the three, and a pass run to remove kept changes one at a time counts for every configuration it includes, so some of the total may already exist. If the drafting assistant's result stops at two, the report calls it provisional. Configurations that were not chosen, each a mix of model, effort and thinking, can stay at a single pass as long as they are marked indicative.